**Translating `isinstance(x, dict)` faithfully**

An exclusion list misclassifies any class that is not on the list, and the rulebook-guided TypeScript port of toml 0.10.2's encoder consequently recursed into arbitrary class instances as tables. A prototype test mirrors Python's `isinstance(x, dict)` instead:

```
Object.getPrototypeOf(v) === Object.prototype || proto === null
```

Putting this positive check into the migration inventory as the definition of `isTable`, and giving the helper a home module because only its meaning and not its place had been specified, made up Amendment 6 of the run1-toml difference report in Anthropic's code-migration-kit-with-claude-code repository.